Decommissioning legacy mainframe batch jobs with serverless functions is a modernization task for which Anthropic and Deloitte present tested frameworks. The two companies file this material under real-world modernization strategies, one of the learning topics of their joint session on code modernization. The frameworks are covered in the on-demand webinar titled "Transform Legacy Systems into Strategic Assets: Code Modernization with AI."